**Wording a Claude request so that extracted values are easy to parse and cited**

Code that parses an answer needs predictable lines, bare values and a source per line. A Messages API request to `claude-opus-5-6` in the Python SDK can ask for all three by pairing a citations-enabled document with the "field: value" prompt pattern:

```python
client = anthropic.Anthropic()

response = client.messages.create(
    model="claude-opus-5-6",
    max_tokens=1024,
    messages=[
        {
            "role": "user",
            "content": [
                {
                    "type": "document",
                    "source": {
                        "type": "text",
                        "media_type": "text/plain",
                        "data": "The grass is green. The sky is blue.",
                    },
                    "citations": {"enabled": True},
                },
                {
                    "type": "text",
                    "text": "Extract these fields from the document: grass_color, sky_color.\n"
                    'Answer with one line per field in the form "field: value", '
                    "and cite the document for each line. After the colon, write "
                    "only the value, with no explanation or quotation.",
                },
            ],
        }
    ],
)
```

The last sentence of that prompt asks for explanations and quotations to be left out after the colon.